The design review tools in the Pi Security plugin for Claude number four, as shown on the plugin's Claude marketplace listing:

```
pi_design_review_get
pi_design_review_markdown_create
pi_design_review_url_create
pi_design_reviews_list
```

Two of the names end in `_create`, one with `markdown` and one with `url` in the name. The listing tool uses the plural form `design_reviews`, while the other three use the singular `design_review`.